The Data Analyst plugin in Anthropic's GitHub repository anthropics/knowledge-work-plugins provides six slash commands, which are commands the user types beginning with a `/`:

- `/analyze`
- `/explore-data`
- `/write-query`
- `/create-viz`
- `/build-dashboard`
- `/validate`

A request can follow the command on the same line, as in the README's example `/explore-data users table`.